Ticket history and customer conversations come from Intercom, while account details and contact information come from HubSpot, the CRM. Internal documentation and runbooks are reached through the knowledge bases Guru and Notion, and bug reports and feature requests through Atlassian as project tracker. Slack supplies internal discussions and customer channel context, and Microsoft 365 supplies customer correspondence through email and cloud storage. These six categories of data source make up the MCP connections included with Anthropic's Customer Support plugin.